**Timeline: the `diagnostics` as-tool run, 2026-10-09**

Anthropic's GitHub repository anthropics/single-agent-loop-kit includes a support-desk example in which a router agent delegates customer requests to subagents. Its "as-tool" example run, pinned to the model `claude-opus-5`, made exactly one change: worklist item 4, in which the `diagnostics` subagent is called as a tool that returns a structured result. A variant is a named set of eval results for one version of the code.

- **13:25 to 13:42 UTC.** The `baseline` variant ran from commit 0610370 with no harness errors:

```
python3 evals/run_eval.py --variant baseline --reps 2
```

- **The change.** It was recorded as variant `v1` on branch `as-tool-diagnostics`, commit 52251d4. Five tests in `tests/test_diagnose_device.py` checked it without a model. They showed that a call lacking a serial number is refused before any model call, that an empty result is an error, and that a malformed result (prose, a missing field, a bad confidence value or an extra field) comes back marked low confidence with a caveat.
- **14:13 to 14:17 UTC.** At the first check-in the person directing the run asked for tasks t01 and t10 to be rerun. Each task got 4 reps, with 0 harness errors. The results went under fresh names, `baseline-t01-t10` from `main` and `v1-t01-t10` from `as-tool-diagnostics`, which left `baseline` and `v1` untouched.
- **The decision.** After the reruns the person kept the change. Step 4 of the kit's process calls for deleting the old delegation route at that point, but the person chose to leave it. As a result `run_subagent` and the `delegate` dispatch in `app/orchestrator.py` still work for `diagnostics`, although the router's enum no longer offers that agent.